**Why AI answers come out generic**

Generic answers are what AIs tend to produce when they lack context about a person's work. For a scientist, the remedy is to supply the research, the methods and the goals, and to arrange for that information to carry over from one session to the next. AI Fluency for Scientists (beta), a Claude Academy course, makes this point and teaches the remedy under the heading "Give AI the context and goals it needs".